Anthropic's reference custom tool loop is TypeScript client code for Claude Managed Agents (beta, under `client.beta.sessions`) that answers the custom tool calls an agent makes during a session. It is the recommended starting point for a client that real users depend on, when a tool call can need approval or can take over 325 seconds. Either condition is enough. The loop needs `@anthropic-ai/sdk` 1.19.0 or later, and you supply two functions, `callTool` to run a tool and `approvedByUser` to ask a person.